A music teacher's practice-plan app catches a JSON parse error while Claude streams a lesson plan into a tool. The developer tries to report the failure back to Claude and finds no ID to attach the reply to.

The tool has eager input streaming enabled (`eager_input_streaming`), so the Claude API sends its input unvalidated. An error `tool_result` has to name the call it answers through `tool_use_id`. When the SDK raises before the `tool_use` block has completed, there is no `tool_use_id` to answer. This happens with the Python stream, which raises `ValueError` from its iterator, and with the Python and TypeScript tool runners (beta).

The client re-issues the request instead, with a cap on retries and with typed API errors such as `RateLimitError` rethrown. The error `tool_result` with `"is_error": true` fits only when the client still holds the block, as in a manual loop after `get_final_message()`.